The Set Plugin Installation Setting endpoint of the Claude Plugins API, `POST /v1/organizations/plugins/{plugin_id}/installation_settings/{target}`, has a rate limit of 60 requests per minute per organization. The limit does not belong to this endpoint alone: all Plugins API requests that create, change or delete something share it. The Plugins API is available to Claude Enterprise organizations only.